# Recovering when a create fails in the Anthropic Terraform provider

**Symptom:** A `terraform apply` using the Anthropic Terraform provider (`anthropics/anthropic`) stopped partway through creating a resource. The API returned a server error, the connection dropped, or someone interrupted the run.

**Why the provider gave up:** After a server error or a lost connection, the provider does not retry most create requests. The first request may have succeeded on Anthropic's side, and sending it again would risk a duplicate object.

**What may be wrong now:** Terraform state is Terraform's record of the objects it manages. After any of the three failures, the object might exist in Claude Platform while state has no entry for it.

**Fix:** Look for the object before you apply again. If it is there, import it with an `import` block that pairs a resource address with the object's ID. For a workspace:

```hcl
import {
  to = anthropic_workspace.research
  id = "wrkspc_01AbCdEf23GhIj"
}
```

Run `terraform plan` to check the result, then `terraform apply` to complete the import. Skipping this step leaves the object unknown to Terraform, so the next apply can either produce a second copy or fail.

**If the failure keeps happening:** Turn on provider logging, which records every request and response, and send it to a file:

```bash
TF_LOG_PROVIDER=DEBUG terraform apply 2> provider.log
```

The provider redacts its own credentials and all schema-marked sensitive fields in the logged API traffic, but a secret can still turn up in another field or an error message. Read `provider.log` before passing it to anyone.